An engineering manager keeps posting the same reminder in team chat: run a review before opening a pull request. People miss it, and she wants it to surface while they are actually working in Claude Code.

The `spinnerTipsOverride` setting puts custom text into the spinner line that Claude Code shows while Claude works. Her tips join the same rotation as the built-in ones, or they can replace the built-in tips. The value is an object with four optional fields: `tips`, `tipsFile`, `label`, and `excludeDefault`. It is unset by default, so only built-in tips show.

A plain string tip is read from any settings file, including the project's `.claude/settings.json`:

```json
{
  "spinnerTipsOverride": {
    "tips": ["Run /review before opening a PR"]
  }
}
```

Anyone with `spinnerTipsEnabled` set to `false` sees no tips at all.